A support lead adds Claude to the escalations channel in Slack. It summarizes the conversation and finds related messages in public channels, but it can't pull an error graph from the company's monitoring tool.

This is how Claude Tag starts out. By default, Claude can read and post in the Slack channels it has been added to, and it can search public channels by keyword. It has no access to external systems until someone adds Claude Tag connectors, the links that let Claude work in those systems. Only an Owner or a Claude Tag admin can add them, so the support lead needs to ask one of those people.

An admin also chooses where each connector applies, from every channel down to one. The monitoring connector can therefore be limited to the escalations channel alone.